A developer building a meeting-notes app on Claude Managed Agents wants to draw an empty message bubble the moment the agent begins its summary and then fill it as words arrive.

Live previews, requested with `event_deltas[]=agent.message` on the stream connection, supply both signals. When a previewed event begins, the stream emits an `event_start` carrying the `type` and `id` of the upcoming event. For `agent.message`, `event_delta` events with incremental text come next:

```json
{"type": "event_start", "event": {"type": "agent.message", "id": "sevt_01abc..."}}
{"type": "event_delta", "event_id": "sevt_01abc...", "delta": {"type": "content_delta", "index": 0, "content": {"type": "text", "text": "Here is the summary"}}}
```

The app creates the bubble on `event_start` and labels it with `event.id`. For each `event_delta`, it finds the bubble through `event_id` and appends the string at `delta.content.text`. The buffered `agent.message` that follows holds the final summary.